# Claude Haiku 4.5 versus Claude Haiku 5.5: thinking compared

The two Haiku models take nearly opposite positions on the `thinking` field of the Claude Messages API. That field's `type` has four possible values: `"adaptive"` (Claude determines whether and how much to think), `"enabled"` (extended thinking against a token budget, a deprecated mode), `"disabled"` (none), and `"between_tools"` (no up-front thinking, with progress updates coming back with text). The last one belongs to Claude Sonnet 5.5 and returns a 400 error on both Haiku models.

**A bare request.** Haiku 4.5 does not think. Haiku 5.5 thinks adaptively.

**Asking for thinking.** Haiku 4.5 answers `"adaptive"` with a 400 error, as Claude Opus 4.5 does, so it needs the budget form. The number below is only an example, but `budget_tokens` itself is mandatory:

```json
{"thinking": {"type": "enabled", "budget_tokens": 4000}}
```

Sent to Haiku 5.5, that same object returns a 400 error, because the newer model rejects `"enabled"`.

**Asking for none.** `"disabled"` turns thinking off on Haiku 4.5. On Haiku 5.5 it is tied to effort, the `output_config.effort` setting for how much work goes into the whole response. It is accepted at `low`, `medium`, and `high`, and it returns a 400 error at `xhigh` or `max`. Claude Opus 5 shares that ceiling.

**Telling them apart in code.** A program that serves both models can consult `capabilities.thinking.types` from the Models API and treat every key as an independent answer. The lookup reports support for a type, which is less than a promise of success: Haiku 5.5 with `"disabled"` at `max` effort is a supported type that still fails on account of the effort level.